Ruben's test pipeline has Claude API access in the staging workspace and now needs it in a second workspace for load testing. His plan is to duplicate the whole setup under a new name.

One federation rule can cover both. The beta endpoint `POST /v1/organizations/federation_rules` takes a single `workspace_id` at creation, and additional workspaces are added through the `/federation_rules/{federation_rule_id}/workspaces` sub-resource. The caller then chooses one enabled workspace at token exchange, and the target service account must be a member of it.

To see where a rule is enabled, Ruben reads `workspace_ids` in the returned rule, the list of tagged workspace IDs. The returned `workspace_id` is a legacy single-workspace binding, and `workspace_ids` is preferred over it. The list may be empty for older rules that carry only the legacy binding, so his inventory script looks at `workspace_id` in that case.